The Live Streaming (Linux) example belongs to the video-sdk skill of the Zoom plugin for Claude, a partner-built plugin kept in the GitHub repository anthropics/knowledge-work-plugins. It lays out a typical pattern of three steps for live streaming from the Zoom Video SDK on Linux. Raw audio and video are captured first. That media is then muxed (combined into one stream) or encoded, as needed. Finally, the result is pushed to an RTMP or WebRTC destination.